For a sales demo, the founder of a mammography scheduling product wants to skip the unfinished front end. Her plan is to open Anthropic's developer website, drop in a real referral, and show the result on screen. She accepted the health-data agreement on that same site, so she figures it qualifies.

The site is the Claude Console, and it plays only one role here. An organization can enable HIPAA readiness, the arrangement for handling protected health information (PHI) under a Business Associate Agreement (BAA), from Console settings. Usage through the Console interface is excluded from that arrangement, so processing PHI through the Console is not covered.

A fictional referral works for a Console demo. Real referrals belong in requests that her application sends to the Claude API (`api.anthropic.com`) from the HIPAA-enabled organization, using eligible features only.